**`makeApiRequest` and `handleApiError` in the mcp-builder example**

`makeApiRequest<T>` and `handleApiError` are the shared utility functions in the complete example of the mcp-builder skill's Node/TypeScript MCP guide (anthropics/skills, only for projects already on SDK v1). The generic `makeApiRequest<T>` sends requests through axios:

```typescript
const response = await axios({
  method,
  url: `${API_BASE_URL}/${endpoint}`,
  data,
  params,
  timeout: 30000,
  headers: {
    "Content-Type": "application/json",
    "Accept": "application/json"
  }
});
```

`handleApiError` turns failures into messages: 404 means resource not found, 403 permission denied, 429 rate limit exceeded, and the `ECONNABORTED` code a request timeout. The example also declares `const CHARACTER_LIMIT = 25000;`.